A C# developer checking when Workload Identity Federation, interactive OAuth or auth profiles became available in Anthropic's Foundry package will find one date for all of them: 2026-05-05. The three authentication capabilities were added to the client in a single release of the Anthropic C# SDK's Foundry package, namely `Anthropic.Foundry` version 0.6.0.